Lena, a freelance web developer, is on a train with only her phone when a client writes that the Tab key skips the menu on their site. Her laptop is at home, and she would like to get the fix started now.

Claude Code, Anthropic's coding product, isn't limited to a terminal or an editor. It can be accessed from a browser, the mobile app or Claude on desktop, and Anthropic presents this access as suited to parallel work or on-the-go coding. Lena's case is the on-the-go kind, so the mobile app is her route. She can type a request like the one in Anthropic's own demo: "The Tab key skips the menu. Can you fix it?" There is one more starting point, because coding tasks can also be kicked off in Slack.